**Q: How do I tell whether an incoming Zoom RTMS media message is audio, a transcript or something else?**

Check its `msg_type`, the number that identifies each kind of message in the Zoom RTMS WebSocket protocol. According to the RTMS connection reference in the partner-built Zoom Plugin for Claude, media data arrives under five message types, numbered 14 through 18:

| msg_type | Media type |
|---|---|
| 14 | Audio |
| 15 | Video |
| 16 | Screen share |
| 17 | Transcript |
| 18 | Chat |

An app that handles transcripts looks for 17, for example, and one that handles chat looks for 18. Camera video and screen share are separate types, 15 and 16. These messages start arriving after the client has finished the media handshake and sent Ready to Receive (msg_type 7).